For weeks, a platform engineer's script pulled the approved client names used to label Claude projects at her agency. This morning it failed with a `400`. Yesterday an administrator had changed that label so that it accepts any text, and the engineer assumed the old names would still be readable.

They aren't readable through List Project Tag Values. This Claude Admin API endpoint returns the values on a project tag key's list, but when the key's `allow_any_value` is `true`, it answers `400` with the error code `tag_key_not_list`. That holds even if the key retains a list from before the switch.

Her script should read `error.details.error_code` in the response body and treat `tag_key_not_list` as "this key allows any value". The Admin API for project tags is in beta for eligible Claude Enterprise organizations.